**Q: A safety classifier sometimes blocks my requests to Claude Fable 5. How do I catch that and hand the request to another model? Do I have to do it in my own client?**

Client code is one option, but there is a server-side one too. The Claude Cookbook recipe "Classifier fallback and billing for Claude Fable 5" (June 2026) shows how to detect safety classifier blocks on Claude Fable 5 and fall back to Opus 4.8. It covers two approaches: server-side fallback, and client-side fallback based on the SDK.

If you stream responses, the recipe addresses streaming behavior as well. It also covers the billing changes that were new when it was published in June 2026. The Cookbook lists it under Responses.